# Troubleshooting: an unfamiliar `svac_...` account in usage data

**Applies to:** Claude Managed Agents (beta), the Claude Console, and the legacy Usage and Cost API.

**Symptoms**

- The usage report from the legacy Usage and Cost API shows usage where `api_key_id` and `account_id` are `null`.
- Grouping by `service_account_id` reveals an ID beginning with `svac_` that nobody on the team created.
- The ID is missing from your list of service accounts, and the Admin API's service account endpoints never return it.

**Cause**

This ID belongs to an Anthropic-managed service account. Anthropic creates one in every workspace where Managed Agents sessions run. Sessions started with a workspace key, and sessions started by a deployment, have their usage reported under it, with the API key and account fields left `null`. Its absence from the Admin API results and from the accounts you created is expected behavior.

**How to confirm**

1. Open the Usage page in the Claude Console (`platform.claude.com/spending/api-usage`).
2. Open the **Account** filter. The managed service account appears there under its ID, which you can compare with the `svac_...` value in your report.
3. Set **Group by** to **API key**. The service account's usage carries the label **Managed Agents**.

**Finding who started a session**

The service account ID tells you which account the usage is reported under. To learn who started a specific session, open the Sessions page (`platform.claude.com/sessions`), which lists every session in the workspace, and check **Created by**.

**Fix for reporting jobs**

If a job attributes usage only by `api_key_id` or `account_id`, group by `service_account_id` as well, so that workspace-key and deployment sessions are attributed.